After choosing a reasoning depth for a farm-irrigation advisor, a developer tidies the repository and nearly deletes the folder of test requests and the scoring script. A teammate also asks to borrow the chosen value for an unrelated tractor-parts search tool.

Both moves are mistakes. The curve from a Claude API effort sweep, pass rate and cost at each `output_config.effort` level, belongs to one workload on one model. The parts tool needs its own sweep. The sample requests and outcome check should stay where the report says they live, since the advisor will need them again. Three events call for a fresh sweep:

- migrating to a different model
- a major change to the prompt
- a shift in the workload, such as orchard growers arriving with different questions

With the sample and check preserved, each re-sweep can reuse them.